The address `mcp.adspirer.com` is where a connector in Adspirer's read-only marketing analytics plugin for Claude connects. That plugin, listed in the Claude marketplace as Adspirer Marketing Analytics, bundles the connector together with its skills, commands and agent. The connector's own name is shorter than the plugin's: it is called Adspirer Analytics.